The `cma-server` program has four jobs in self-hosted Claude Managed Agents: serving the API, running the agent loop, storing agents, sessions, and each session's history, and calling the inference provider whenever the agent needs the model. An agent's shell and file tools are never executed by `cma-server`. Workers handle them, taking work from the server and running those tools in your sandboxes. Each worker is either an `ant beta:worker` command or an SDK worker.